A solutions architect is drawing a system diagram for his team's new coding setup and gets stuck on one box: where the model actually does its computing. He assumed that anything bought through Azure must run on Azure, then heard otherwise from a colleague.

For Claude Code on Microsoft Foundry, the answer depends on a choice made during provisioning. When someone configures a Claude model deployment in Microsoft Foundry, they also pick its hosting option. That option determines whether inference, the work of generating the model's responses, runs on Azure or on Anthropic infrastructure.

The choice is part of configuring a deployment, so the architect asks which hosting option was selected for the Claude Opus, Claude Sonnet and Claude Haiku deployments and labels his diagram from those answers.